**Q: I'm pretty new to all this and have never made a plugin before. If I add Plugin Management from the Claude marketplace, will anything in it actually walk me through starting from nothing?**

It will. Plugin Management includes a skill named `create-cowork-plugin`, which guides users through creating a new plugin from scratch in a cowork session. The skill's description says to use it when users want to create a plugin, build a plugin, make a new plugin, develop a plugin or scaffold a plugin, so a request phrased in any of those ways fits it. For adapting a Claude Code plugin to a specific organization's tools and workflows, Plugin Management has a separate skill, `cowork-plugin-customizer`.